For one reunion, an alumni association's site had to sort a guest list by graduation year. Claude Opus 4.6 produced a reusable sorting utility with pluggable strategies, in case other orderings were wanted someday.

Unnecessary abstractions are one form of the overengineering that Claude Opus 4.5 and Claude Opus 4.6 tend toward. Anthropic's sample prompt for minimizing overengineering has a rule for exactly this, which the developer can add to the agent's prompt:

```text
- Abstractions: Don't create helpers, utilities, or abstractions for one-time
operations. Don't design for hypothetical future requirements. The right amount of
complexity is the minimum needed for the current task.
```

Both prohibitions apply to the guest list. Sorting it happens in one place, so it is a one-time operation and gets no utility. The other orderings are hypothetical future requirements, so Claude is told not to design for them.